"Work you'd normally plan in quarters now finishes in days," Anthropic wrote in May 2026 about a new Claude Code feature. Behind that claim are tens to hundreds of parallel subagents working in one session, directed by orchestration scripts that Claude writes dynamically, with the work checked before the user receives it. The feature is called dynamic workflows.